**Q: Claude Code just said it "published an artifact." What is that, exactly? A file in my repo?**

It's a web page rather than something you read in the terminal. In Claude Code, an artifact is a live, interactive page that Claude Code publishes from your session to a private URL on claude.ai. You view it in a browser. The page isn't a frozen snapshot: as the session keeps going, it updates in place, so the same browser page reflects the newer work. A dashboard of deploy failures with metric cards and charts is a typical example. The feature is offered on the Pro, Max, Ultra, Team, and Enterprise plans, subject to further availability requirements.